A catalog audit under the catalog-listings skill in Anthropic's anthropics/commerce-agents repository begins with `search_listings`, called with an empty query and the quality filter. Claude, as the merchant agent, is then to run `get_listing` on the candidates to read their full records. Every listing is measured on the same four things: missing attributes, descriptions too thin to search on, a category the record contradicts, and no image where the type usually has one.